**I'm new to this and just connected my Mem notebook to Claude. I honestly have no idea how to phrase a request. Are there any sample prompts I could start from?**

Yes. The Claude Marketplace listing for Mem, the AI notebook, offers three example prompts:

- "Search my notes for pricing strategy and validate our thinking with research."
- "Create a note from this chat and add it to our GTM collection."
- "List all open tasks from this week's notes and add to my to-do list."

Each is written in ordinary language and pairs two steps. The first finds existing notes on a topic and then checks the thinking with research. The second turns the current conversation into a note and files it in a collection named GTM. The third gathers open tasks from the week's notes and puts them on a to-do list.